With `initial_events`, a Claude Managed Agents session receives its first events in the same request that creates it. The array is optional and is processed in list order. Only `user.message` and `user.define_outcome` events are accepted, up to 50. A non-empty list creates the session directly in `running` status, without passing through `idle`. Python example:

```python
session = client.beta.sessions.create(
    agent=AGENT_ID,
    environment_id=ENVIRONMENT_ID,
    initial_events=[
        {"type": "user.message", "content": [{"type": "text", "text": "Review the auth module."}]},
    ],
)
```